**List Plugin Versions and Get Plugin Version (Claude API)**

List Plugin Versions returns the versions of one Plugin, with the newest first. Get Plugin Version retrieves a single version, either the one matching a version ID or the Plugin's newest version. Both are GET calls among the Claude API's beta Organization endpoints, and both take the Plugin's ID in the path.

```
GET /v1/organizations/plugins/{plugin_id}/versions
GET /v1/organizations/plugins/{plugin_id}/versions/{version}
```